**Q: I'm scripting shared drive management with the Google Drive API. Is a name enough to create one, and what else can I do with them?**

A name is the whole body, but the call needs one more thing. According to the Google Drive API v3 reference in the google-drive-api skill of Anthropic's claude-tag-plugins repository, `POST /drives` takes `{"name": "..."}` and requires a client-generated `requestId` query param for idempotency.

`GET /drives` lists the shared drives the user is a member of, with the params `pageSize`, `pageToken`, `q` and `useDomainAdminAccess`. On `/drives/{driveId}`, `GET` reads a drive, `PATCH` renames or restricts it, and `DELETE` deletes it. `POST /drives/{driveId}/hide` and `POST /drives/{driveId}/unhide` hide it from, or return it to, the user's default view.